Before sending his notes to the CFO, a junior analyst at a shipping company rereads his line on freight costs: "higher than expected." He suspects it will come back with questions, but he has no standard to check it against.

Anthropic's finance plugin includes a variance-analysis skill with a six-point checklist for variance narratives, the short texts that explain why a figure missed its comparison. A good one is:

- **Specific:** it names the actual driver, not just "higher than expected".
- **Quantified:** it gives the dollar and percentage impact of each driver.
- **Causal:** it explains why the variance happened, not just what happened.
- **Forward-looking:** it states whether the variance is expected to continue.
- **Actionable:** it identifies any required follow-up or decision.
- **Concise:** it runs 2-4 sentences, not a paragraph of filler.

His line fails the first test outright. The skill also asks that qualified financial professionals review such analyses before reporting.